Three questions matter to a chess coaching site about its nightly game-review agent. Did tonight's job start? Has someone paused the schedule? How is the work itself progressing? The developer wants the answers pushed to the server rather than fetched on a timer.

Claude Managed Agents (beta) splits these signals for a scheduled deployment, which starts agent sessions on a cron schedule:

- **Deployment run events** are webhook events that report the outcome of each scheduled run.
- **Deployment events** are webhook events for lifecycle changes, such as a paused, unpaused or archived deployment.
- **Session events**, delivered on the event stream or through webhooks, track the lifecycle of the session that was started.

A `deployment_run` webhook event carries the run ID as its `data.id`. The server passes that ID to the endpoint that retrieves a single run:

```text
GET /v1/deployment_runs/{deployment_run_id}
```

The run contains a `session_id` on success, or an `error` on failure.